Before paying more for speed on the Claude API, ask whether an unpaid change reaches the same part of the wait. Generation time, roughly output tokens divided by output speed, shrinks when a response contains fewer tokens, thinking included, and that adds nothing to the bill, though it still needs a quality check. The paid option on that term should have its price and its gain laid next to each other so that it is not the only answer considered. That paid option is fast mode.